**`network.allowPlaintextHeaderSet` in srt**

`network.allowPlaintextHeaderSet` is an Anthropic Sandbox Runtime (srt) option that lets an allow decision from the `filterRequest` callback set headers on plain-HTTP requests. It is off by default, since a header set there would travel in cleartext. While it is off, any request the proxy receives in cleartext, an absolute `https://` URI included, is refused with 403 and not forwarded if its allow decision carries `setHeaders`. The callback's second argument reports `scheme: 'http'` for these requests. Allows without `setHeaders` are unaffected, and header removals always apply.